**Draft and Withdrawn (plugin bundles, Claude directory)**

**Draft** and **Withdrawn** are two of the statuses that the Claude directory's developer portal gives a plugin bundle. **Draft** means that nothing has been sent to Anthropic yet, so the developer acts next by selecting **Continue submission**. **Withdrawn** means that nothing is under review and nothing is listed, and no one has an action to take.